**Q: I'm a junior developer wondering where the job is heading. What has Thomson Reuters' CTO said about which skills count now?**

Speaking of his own engineers in Anthropic's July 8, 2026 article, Joel Hron said, "The act of writing lines of code is no longer the job." In his view the skills that matter most now are systems thinking, judgment and taste. He also sees the pattern spreading past engineering. AI, Hron said, is making people "more T-shaped," meaning able to reach across product, design and finance rather than staying in one lane.